Sometimes Claude lacks information it needs to help a user, such as the exact time. In that case it can decide to call code you have written, receive what that code returns, and draw on the result when composing its answer. This code is an ordinary function, written in Python throughout the Claude with Amazon Bedrock course, and it is called a tool function.